`.claude/plugin-name.local.md` is the file that the basic interactive command template in Anthropic's plugin-dev command-development skill creates from a user's replies to the AskUserQuestion tool. In this Claude Code slash command, answers become YAML frontmatter fields, each multi-select feature is set to true if selected, and a Markdown summary follows.

```yaml
---
deployment_target: [answer from Q1]
environments: [answer from Q2]
features:
  auto_scaling: [true if selected in Q3]
  monitoring: [true if selected in Q3]
  ci_cd: [true if selected in Q3]
  backups: [true if selected in Q3]
---

# Plugin Configuration

Generated: [timestamp]
Target: [deployment_target]
Environments: [environments]
```